TRY's use of Claude Enterprise shortened research processes from days to hours, according to Anthropic's case study of the Norwegian communications group. First-draft quality improved, so fewer revisions were needed. The case study also reported increased capacity to respond to RFPs (requests for proposals) and new business opportunities, and greater job satisfaction following a reduced administrative burden on creative and strategic staff.